**Q: I figured our gateway could read who asked from Claude Tag's token and block Slack guests that way. Does that work?**

It doesn't, because the identity token that Claude presents through federated agent access doesn't name the person who asked. Wherever Claude can use a federated connection, it can use it for anyone it answers in that channel, including guests and, in Slack Connect, the other company's people. Grant that channel's agent only the access you would give everyone in the channel.

Public channels shared across workspaces in an Enterprise Grid widen the audience further. Sessions in other channels can use the same agent ID, so grant that agent only the access you would give everyone in those channels too.